**Q: Hi all! Our agency ships both Ruby and PHP projects, and a client wants Claude through their Google Cloud project. What do we add to each app, and which class do we instantiate?**

Both languages pair the Anthropic SDK with a Google auth library when calling Claude Models on Google Cloud (Google managed).

The Ruby app uses `Anthropic::VertexClient` and needs two gems:

```bash
bundle add anthropic
bundle add googleauth
```

The PHP app uses `Anthropic\Vertex\Client`, and a single Composer command brings in both packages:

```bash
composer require anthropic-ai/sdk google/auth
```

Watch the spellings: the Ruby gem is `googleauth`, while the Composer package is `google/auth`. Either client authenticates with Application Default Credentials, and your client's Google Cloud project must be able to use Agent Platform.